Before code or a command-line tool can call the Claude API, it needs a credential, and Claude Platform offers a choice of three kinds. One is obtained by logging in interactively with OAuth. Another is the familiar API key. The remaining one goes by the abbreviation WIF, which stands for Workload Identity Federation.